If Claude still follows its earlier custom instructions, skills, or plugins in an ongoing Slack thread after an admin moved a bundle of access, that is expected: running threads hold on to what they began with. Naming the service in a request does let Claude use a newly added connector in such a thread. To see the whole result, start a fresh top-level thread, since Claude Tag applies bundle placement changes fully in new threads only.